During a design review for a surf-forecast app built on Claude, a teammate asks whether anything Anthropic deletes from the company's bucket is really gone or only hidden. The answer depends on the role.

Customer-owned storage, under Enterprise Frontier Safeguards (EFS, in beta), places Sealed Safety Data in the customer's Amazon S3 bucket, and two IAM roles share the deleting of that data.

The `maintenance` role may put delete markers on objects under `slab/`, `media/` and `slab-manifest/`. It never removes an object version, so its marker leaves the versions in place.

The `media-erasure` role does permanent removal, but narrowly. It lists `media/` and permanently deletes object versions under that prefix, and it is allowed nothing else. It has no permissions on the bucket's KMS key either.